Matt Noe, Co-founder and Chief Product Officer of Eve Legal, named Claude's temporal reasoning as the standout in Anthropic's case study on the plaintiff-law platform, written when Claude Opus 4.8 was Eve's production default for its most complex work. Injury cases hinge on timelines, so a model has to reason precisely about when treatments happened and in what order. Noe also said, "Faithfulness and grounding on long documents is another dimension where we measure models, and Claude always stands at the top."